**Finding reports, plans, task lists, pastes, and mods that Claude Code saved**

Everything listed here lives under `~/.claude/` and is removed after the `cleanupPeriodDays` retention period (30 days by default):

- An `/insights` report (`report.html`, timestamped copies, cached per-session analysis data) is in `usage-data/`.
- A plan mode file is in `plans/`.
- A task list is in `tasks/`.
- The text of a large paste is in `paste-cache/`.
- A mod that Claude wrote during a session is in `dev-mods/<session>/`.